**Q: TypeScript LSP plugin, Claude Code. What do I actually type to use it?**

You ask Claude in ordinary language. The claude.com marketplace listing for the TypeScript LSP plugin gives three example requests: "go to the definition of this function", "find all references to this variable", and "check for type errors in this file". Each matches one of the plugin's features, namely go-to-definition, find references and error checking. These requests apply once the plugin is installed, at which point it activates automatically for TypeScript or JavaScript files and its language server analyzes code in the background.